**Since Claude Code scans subagent output, can I stop worrying about limiting what my subagents can access?**

No, keep those restrictions. The scan that Claude Code runs on a subagent's final report is not a substitute for restricting what a subagent can reach. It makes no judgment about whether content is malicious; it only adds backslashes and a marker line to certain patterns.

The scan also doesn't alter what an instruction inside a report is able to do. If a report leads Claude to make a tool call, that call still passes through the session's permission checks and sandboxing, the same as it would without the scan.